Luis is a graduate student in history with a long task list: formatting citations, sorting archive photos, drafting the argument of his thesis chapter. A friend tells him that skilled AI users hand everything over to the machine, and Luis suspects that is wrong.

Claude Academy's course AI Fluency for Students supports his suspicion. According to the course, being fluent with AI means making thoughtful decisions about what to automate and what not to automate. Choosing to keep a task out of AI's hands is part of fluency, just as delegating one is.

Luis can go through his list one item at a time and decide deliberately which tasks to give to AI and which to do himself. The course teaches enduring principles meant to help students with these decisions about when and how to use AI.